# How a monthly close ends up on a wrong number

A month-end close can mislead by counting something twice, by reporting a gap that is not real, or by leaving spending out. The month-end-prep skill in Anthropic's Small Business plugin has a rule against each of these.

Double counting is the risk when two accounting ledgers are connected. The skill's rule is to "read both, total from one." Claude is to ask which ledger holds the books being closed and to name it as the source of record in the close packet, the document later forwarded to accountants and lenders. Every total, and the reconciliation itself, runs against that named ledger. The second ledger is read for whatever it uniquely holds, such as a bank feed the first one lacks or a bill register. Reconciling against both, or summing a figure across the two, is ruled out.

A false gap is the risk with Shopify, whose settlements the skill treats as a first-class leg and a common cause of unexplained gaps. Because an order, its payout and its fees fall on different dates and in different amounts, gross order value never ties to a net payout, and the mismatch is not an error. The remedy is three separate pulls: gross orders by date, net payouts by settlement date, and the fees and refunds that make up the difference. Payouts are then reconciled to the bank and orders to revenue. Merging those two reconciliations yields a phantom discrepancy every month.

Omission is the risk with card spend and expenses. From Ramp and Expensify the skill pulls outstanding transactions and unsubmitted expenses, and it lists anything uncoded as an open item in the packet. An owner who never sees those items closes on a wrong number.